**Cache tiers in Claude API prompt caching**

Cache tiers are the three layers that make up the Claude API prompt cache: tools, system and messages, in the order the prompt is rendered. Invalidation flows downward only. A change discards the tier it belongs to and every tier after it, and the tiers before it stay readable. A system-level change therefore costs the system and messages caches but spares tools, and a messages-level change spares both tools and system. Only a change that reaches the first tier takes all three.